**Filling in a table of Claude API features and their zero data retention eligibility. What goes in the bash tool row?**

Mark it eligible, with a caveat. The bash tool is eligible for zero data retention (ZDR), and restrictions apply to Covered Models. Record both parts, because "eligible" alone would overstate the position for those models.

A second detail for the row is where execution happens. The bash tool is a client-side tool that runs in your environment: Claude returns a `tool_use` block naming a shell command, your application executes it in a bash session it owns, and the output goes back to Claude in a `tool_result` block.